**Ten kept, two new, one refused: what a Claude Tag Bundle stores**

A request lists ten plugins that a Bundle already has plus two it doesn't. Only those two count as added, so only they are tested for owner, marketplace, approval, scanning, groups, plugin setting, marketplace default and skills. If one falls short, neither is saved and the Bundle stays as it was. The response is `400` with `plugin_not_available`. Separately, an organization with restricted changes might be blocked from every addition. These rules govern Update Bundle Plugins in the Claude Tag API, a Claude Enterprise-only beta.